Finding relevant precedents, drawing out key legal principles, and condensing complex arguments are tasks that Claude can perform across large bodies of case law, statutes, and commentary. Handing them over lets legal professionals spend their attention on strategy and deeper analysis. A team that wants this speedup meets one of the key indicators for using Claude in legal summarization: the wish to streamline and expedite legal research.